To get Claude Code's visual terminal interface back after using screen reader mode, undo the step that switched the mode on. If it came from the user settings file, change `axScreenReader` to `false`. If a shell variable did it, unset `CLAUDE_AX_SCREEN_READER`. A session enabled by flag just needs a launch without `--ax-screen-reader`. There is also a way to hold the mode off while the setting stays `true`, which is to set `CLAUDE_AX_SCREEN_READER` to `0`.